**`system_prompt_addendum` appears in two Claude Tag events**

`system_prompt_addendum` is the name that the Activity Feed puts in `updated_fields` when Claude Tag instructions change. In `ccr_agent_updated`, it refers to the `instructions` setting of a Slack channel or workspace. In `ccr_agent_proxy_profile_updated`, it refers to the instructions of a Bundle, which event names call a proxy profile. The Bundle event signals the edit but doesn't hold the text of the instructions. The Claude Tag API is in beta and available to Claude Enterprise organizations only.